Two endpoints in Fatima's list are switched off. She is a support engineer at a language-learning company, and her manager wants to know whether a teammate turned them off on purpose or Anthropic did it.

The `disabled_reason` attribute separates those cases. On each item of the `anthropic_beta_organization_webhooks` data source, in the public beta Anthropic Terraform provider, this String says why Anthropic disabled the webhook endpoint automatically. It is an empty string in two situations: when the endpoint is enabled, and when you disabled it yourself.

An empty value alone therefore doesn't prove the endpoint is working, so Fatima reads it together with `state`. A "disabled" state with text in `disabled_reason` points to an automatic disable. A "disabled" state with an empty string means her own organization disabled it. Re-enabling happens through the API, since Terraform does not change `state`.